Saving a package mirror's addresses doesn't finish the setup for Claude Science. Network access comes next: the mirror's host must be added if allowed sites are set to **None**, and the setting **Use the internet while making files** (in some accounts, **Allow network egress**) must be on. Both are done in **Settings > Capabilities**, or by an Owner in **Organization settings > Capabilities** for Team and Enterprise plans. Once any mirror login is saved as well, every computer needs its Claude desktop app restarted.